**The NDA review in the Commercial Legal plugin is a tool for the lawyers, right? Sales still has to send every NDA to legal first?**

It's the other way around. The nda-review component of the Commercial Legal plugin for Claude is built for sales and BD (business development) staff to self-serve before pinging legal. It is a reference for fast triage of inbound NDAs (non-disclosure agreements), sorting each one into GREEN, YELLOW or RED. The stated purpose of that triage is that the team spends lawyer time only on the NDAs that need it, so nda-review is designed to come before contact with legal.